A DevOps engineer studying how the Claude Agent SDK for Python is tested has two questions: when do the tests against the live service run without someone starting them on a laptop, and where does the credential come from?

The end-to-end tests in `e2e-tests/` are part of the project's CI (continuous integration). The e2e-tests README lists two triggers. One is a push to the `main` branch, handled via GitHub Actions. The other is manual workflow dispatch, where a person starts the workflow by hand. For the credential, the workflow uses `ANTHROPIC_API_KEY` from GitHub Secrets. The key is needed because the tests make actual calls to the Claude API, and they fail when `ANTHROPIC_API_KEY` is not set.